A hospital-cafeteria caterer keeps a runbook for the Kubernetes link between Claude and its menu-planning server, and one entry is blank: when should the certificate step be on, and when off? Argo CD deploys the link, and the certificates come from the caterer's own certificate authority (CA).

The link is the MCP tunnel stack in Claude Enterprise, and the switch is the chart value `setup.skip`. Let the first sync run the setup component, then set this value and sync once more:

```yaml
setup:
  skip: true
```

With your own CA, `true` is the normal state. Four events call for a single full sync with `setup.skip: false`: a new CA, a new cluster, the loss of the Secret that the setup component created, and a new tunnel ID or domain. After that one sync, return the value to `true`.